**My parser expects a delta for every block, and web search results break it**

*I assumed each content block in a Claude stream gets at least one `content_block_delta`. With web search, I see a start and a stop with nothing between. Am I dropping events?*

You aren't. A block in a Claude Messages API stream can have any number of deltas, including zero. These blocks arrive whole, with no `content_block_delta` events:

- `redacted_thinking` blocks, unless you ask for token estimates.
- Server tool results, such as `web_search_tool_result`.
- The `fallback` block at each model boundary of a server-side fallback, where the serving model changes.

Change the parser so that a `content_block_start` followed by its `content_block_stop` counts as a complete block, with no delta required in between.